**Telling from telemetry whether a sandbox ran on an SSH host**

Claude Code on an SSH host may report no running sandbox, a sandbox that Claude Desktop can't match to the policy, or nothing at all. When the check fails, Claude Desktop records these in the `sandbox_on` attribute as `false`, `true`, or absent. The cause comes in `reason` as `unsupported`, `cannot_start`, `overridden`, or `unknown`, and `backend_kind` is `ssh`. Silence in the collector proves nothing, because refused session starts and sandboxes that break after passing the check are never reported this way. The OpenTelemetry event with these attributes is `desktop_ssh_sandbox_check_failed`.